**What "subagent" means for wall-clock time and for cost**

*Q:* Okay, so a colleague keeps telling me to "fan out to subagents" for our Claude API code auditor, which checks a few unrelated modules in turn. What is that concretely, and is our spending cap just for the main agent?

*A:* A subagent is a separate request with its own context that handles one independent piece and returns only its finding. Run the pieces concurrently and the task waits for the slowest one instead of the sum of them all. As for the cap, it covers the whole configuration, main agent and subagents together. Budget for that, because subagents can add cost: each one reads its own context.